**Q: Am I right that if I change an assumption in my spreadsheet, Claude can update the related slide and memo too?**

Yes, that is how Anthropic describes Claude for Microsoft 365, its set of add-ins for Excel, PowerPoint, Word and Outlook. Adjust an assumption in Excel, and the chart in PowerPoint and the number in your Word memo update automatically. The detail to remember is that Claude works across open files. Anthropic's guidance is to keep the spreadsheet, the deck and the memo open side by side, and changes will then flow between them.